`bedrock-2023-05-31` is an API version string for Claude on Amazon Bedrock's `bedrock-runtime` endpoint, and its location depends on the client. Boto3, the AWS SDK for Python, carries it in the JSON body under `anthropic_version`. The Anthropic Rust SDK sets it as a default header spelled `anthropic-version`, which is required for models numbered 4.6 or lower.

```python
body = json.dumps(
    {
        "max_tokens": 256,
        "messages": [{"role": "user", "content": "Hello, world"}],
        "anthropic_version": "bedrock-2023-05-31",
    }
)
```

```rust
let client = bedrock::ClientBuilder::from_env()
    .region("us-west-2")
    .default_header("anthropic-version", "bedrock-2023-05-31")
    .build()?;
```